**Q: We restrict resource locations in Google Cloud. Is the EFS bucket stuck in one region, and can I edit my choice later?**

You have a choice up front. The **Connect storage** dialog for Enterprise Frontier Safeguards (EFS, in beta) shows `us-east5` under **Google Cloud region**, and you can keep it or select another region. Whichever you pick, `constraints/gcp.resourceLocations` has to allow it.

Editing later is not so simple. Three values are locked once you click **Continue**: the region, the project number, and the bucket name, which should be new and unlikely to be in use. Changing any of them means deleting the storage destination (Anthropic's record of your bucket) and connecting it again.